**The `trigger_context` field of a deployment run**

`trigger_context` is a top-level object in the response of Get Deployment Run, the beta Claude API endpoint that returns the record of a single Managed Agents deployment execution. In the example response, its `type` is `"schedule"`, and it includes a timestamp in `scheduled_at`:

```json
"trigger_context": {
  "scheduled_at": "2019-12-27T18:11:19.117Z",
  "type": "schedule"
}
```